**I think every tool in the Allo plugin for Claude starts with the same prefix. Am I remembering correctly?**

Yes, for the tools that the listing names. Each tool shown on the Allo plugin's Claude marketplace page begins with `allo_`. Allo is the plugin for SMS, call transcripts and recordings, and CRM (customer relationship management) contacts and deals. Five of the listed names show the pattern:

```
allo_crm_search
allo_get_me
allo_get_calendar
allo_get_call_flow
allo_get_team_analytics
```

The names are lowercase, with underscores between words. After `allo_`, most continue with a verb such as `get`, `add`, `create` or `delete`, as in `allo_get_calendar`. The tool `allo_crm_search` is ordered differently, with `crm` coming before `search`.